After receiving a company research document, a portfolio manager waits for the financial model to follow. Nothing more arrives, and she wonders whether something broke.

The pause is intended. She is using the initiating-coverage skill, which builds first-time equity research reports in five tasks and belongs to Anthropic's anthropics/financial-services repository. Its instructions state in capitals: "THIS SKILL OPERATES IN SINGLE-TASK MODE ONLY."

Under those rules Claude is to execute exactly one task per user request, deliver the outputs, confirm completion, and then wait until the user explicitly requests the next task. It is told never to chain tasks together automatically and never to assume the user wants to proceed. To get the model, the manager has to send a new request naming the task, in a form such as:

```
"Do Task 2 of initiating-coverage for Tesla"
```